**Q: I've been gluing LangChain, pandas and a vector database together for years. Am I right that Pixeltable is pitched as a replacement for that whole stack?**

Yes, that is the claim in the Pixeltable plugin's Claude marketplace listing. It says: "Instead of stitching together LangChain, pandas, and vector databases, you work with a single unified system where inserting a row automatically triggers the entire computed-column pipeline." There are two parts to that statement. First, one system, Pixeltable's declarative table framework, takes the place of the separate tools you would otherwise combine. Second, the trigger for processing is the row insert: according to the listing, adding a row to a table is enough to set off the whole pipeline of computed columns automatically.